**Troubleshooting MCP resources in Claude Code**

A resource is data that an MCP server offers for a person to attach to a message. With the MCP Python SDK, each one is a function with `@mcp.resource()` and an address on the line above it.

**The new resource isn't listed.** Resources appear when you type `@` in Claude Code, in the same menu as your files. If one that you just wrote is missing, check whether the running server has your new code. For an MCP server on your own computer, Claude Code launches the server with each session, so start a new Claude Code session. For a server that runs elsewhere, deploy the new code. Then type `@` again and pick the resource to attach it.

**The attached data is out of date.** The resource function runs every time someone attaches the resource, so look at where the function gets its data. Have it fetch from the system that keeps the data. An agenda resource, for example, can ask a booking system on each run:

```python
response = await api.get("/events/spring-workshop/agenda")
```

With that call in the function, a planner's change to a talk's time reaches the next person who attaches the agenda.

**Only one event's agenda is available.** This is expected when the function has a fixed address. A function registered at `agenda://spring-workshop` returns the spring workshop's agenda and nothing else. To offer the agenda for a different event, add another function with its own address, then start a new session or deploy as described above.